A platform engineer at a publishing house reviews her team's Claude requests. A colleague tried to say who may call a tool by writing `"code_execution"` in a list, and she wants to know which strings are valid.

The field is `allowed_callers`, an optional array on tool definitions in the Claude API's beta Messages endpoint. The definitions `computer_20241022`, `computer_20250124`, `memory_20250818` and `text_editor_20241022` each accept it, with four possible values: `"direct"`, `"code_execution_20250825"`, `"code_execution_20260120"` and `"code_execution_20260521"`. The bare string `"code_execution"` is not among them, and neither is `"code_execution_20250522"`, even though a code execution tool of that version exists.

```json
{
  "type": "memory_20250818",
  "name": "memory",
  "allowed_callers": ["direct", "code_execution_20260120"]
}
```

Because the field is optional, a definition without it is also well formed.